A logistics company has merged two teams and plans to retire the older of its two Slack workspaces. Dana, who runs IT, wants to unhook that workspace from Claude Tag, the Claude that works in their Slack channels with its own accounts, and she figures she can think about the consequences afterward.

The control is easy to find. From the Claude Tag page, she opens the Slack page, stays on the General tab, and looks under Connected workspaces, where every connected workspace has a Disconnect.

She should think first, though. Deletion of that workspace's Claude Tag data begins right away once she disconnects. What survives is the organization's access bundles, the sets of credentials and repositories bound to scopes. If Dana only wanted Claude Tag to stop answering, an enable switch does that job: turning a scope's switch off stops Claude Tag there.